**Worked example: from finance tasks to tracker entries**

Suppose an in-house team runs /expansion-kickoff in the employment-legal plugin from Anthropic's claude-for-legal repository. The international-expansion skill that it loads lists three jobs for Finance / Payroll in Step 3: identify a local payroll provider (or confirm that the employer of record, or EOR, handles it), budget mandatory employer contributions, and set up local banking if the company forms an entity.

The skill tells Claude to generate one tracker item per action across Steps 2-4 and not to collapse actions together, so that each item can be completed and traced to a single owner. The finance jobs therefore become separate entries. The first could read:

```yaml
  - id: 1
    category: finance
    item: "Identify local payroll provider"
    owner: "Finance / Payroll"
    status: open
    due: null
    questions:
      - "Have we identified a local payroll provider?"
    notes: ""
```

All eight fields of an open item appear here: `id`, `category`, `item` for what needs to happen, `owner` for a function or person, `status`, `due` as an ISO date or null, `questions` drafted in Steps 2-4, and `notes`.

The same payroll question shows up in the written plan, whose stakeholder part lists the Step 3 questions for tax counsel, Finance / Payroll and HR / Total Rewards, plus the full Step 4 briefing request for outside counsel. Whether payroll runs through an EOR depends on a decision that the skill frames but does not make. The plan's "EOR vs. Entity" part holds the Step 2 table, a permanent establishment risk flag if applicable, and questions for the CFO and tax. Drafting the local employment agreement is flagged as work for outside counsel.